**I keep hunting for a key to read the compliance Activity Feed, but we run Claude Models on Google Cloud (Anthropic managed). What am I missing?**

There is no key to find. Organizations on Claude Models on Google Cloud (Anthropic managed) create neither a Compliance Access Key nor an Admin API key. You read the Activity Feed with Google Cloud credentials, sending requests to the base URL without the workspace and appending this path:

```
/v1/compliance/activities
```

The Compliance API has to be enabled first. Someone with the `roles/claude.admin` IAM role opens the Claude Console from the Google Cloud console, then turns on the **Compliance API** toggle on the Compliance page. Enablement is the only setup step for this kind of organization.